**Decision guide: does the Runpod plugin for Claude match the job?**

Three questions help a person judge whether the Runpod plugin in the Claude marketplace covers what they need.

*Does the work involve one of the listed task areas?* The plugin is meant for running tasks on Runpod, and its listing gives pods, serverless, templates and volumes as the kinds of task involved. Someone whose job concerns a Runpod volume or a Runpod template is working within that list. The tools used to carry out the tasks are runpodctl and flash, both named in the plugin's description.

*Is the need for understanding as well as action?* A person might want an explanation of Runpod concepts, or a worked route to follow, in addition to having a task run. The plugin addresses this too: beyond running tasks, it includes conceptual guidance along with what the listing calls "worked golden paths."

*Does it matter where the plugin comes from?* For anyone who checks origin before choosing a plugin, the listing offers two separate statements. The agent skills and the MCP (Model Context Protocol) server that the plugin provides are described as the official Runpod ones. Separately, the plugin's entry in the Claude marketplace is marked as Anthropic verified.